# Questions and answers: a developer is blocked by a Claude apps gateway cap and wants more

**How does the developer learn what to do?**
Claude Code shows them the `429` message that the gateway returned. If you set `admin.blocked_message`, your text is included, so it is the place to point people to your process.

**Can they file an increase request through the gateway?**
No. The gateway doesn't serve Anthropic's `spend_limit_increase_requests` endpoints. An admin raises the cap through the gateway's admin API.

**How do I see which limit they hit?**
Call `GET /v1/organizations/spend_limits/effective`. For each principal and period it reports the resolved cap and the spend to date. To see the configured caps themselves, call `GET /v1/organizations/spend_limits`, optionally with `scope_type=user`, `rbac_group`, or `organization`, and with `limit`, `after_id`, or `before_id`.

**How do I raise it?**
Send a `POST` for the scope and period. It creates the cap if none exists for that pair and updates it otherwise. This per-user override sets $750 a month for the developer whose OpenID Connect `sub` is in `$DEV_SUB`:

```bash
curl -sS https://claude-gateway.internal.example.com/v1/organizations/spend_limits \
  -H "x-api-key: $GATEWAY_ADMIN_WRITE_KEY" \
  -H "Content-Type: application/json" \
  -d "{\"scope\": {\"type\": \"user\", \"user_id\": \"$DEV_SUB\"}, \"amount\": \"75000\", \"period\": \"monthly\"}"
```

Each period enforces independently, so a developer over a daily cap stays blocked after a monthly increase.

**Is the change recorded?**
Yes. The transaction that alters a cap also writes a row to `admin_audit` holding the before and after values. It is attributed to `admin-key:<id>` when a key was used, or to `oidc:<sub>` when an admin used a gateway bearer token. Read the trail with `GET /v1/organizations/spend_limits/audit`, which puts the newest entries first and accepts `limit` and `after_id`.